Two agent and task needs changed in Claude Code 2.1.83. For getting a background task's output, the preferred approach became calling `Read` on that task's output file path, and the tool this superseded, `TaskOutput`, was deprecated. For having an agent's first turn submitted automatically, the release allowed a new entry in the agent's frontmatter, named `initialPrompt`.